**What happens to past sessions when a Desktop scheduled task is removed**

A local scheduled task that has run many times in Claude Code Desktop leaves behind a series of sessions, one started by each run. Getting rid of the task does not erase them: Desktop moves those sessions to an archived state instead of deleting them, while the task itself goes away. This is how the **Delete** action on the task's detail page behaves.